Working from a hotel room, a developer on a ski-resort lift-pass app opens the Claude Console and gets a page titled **Your current network can't access this organization**. His colleagues back at the office get in without trouble.

The block comes from IP allowlisting, a beta feature that admits covered requests to an organization only from IP ranges on its list. The hotel's address isn't listed. His first move needs no help from anyone: connect to a network that is on the list, such as the company VPN or the office network, and then click **Try again**. If the page shows no **Try again** button, reloading it does the same job.

This first step is identical for people blocked from a Claude Enterprise organization. Asking someone to edit the list comes next, when no listed network is within reach.